Twenty-four European markets are served by the bank featured in one of Anthropic's customer stories about Claude. That bank offers its customers, described as digital-native, an entirely digital way to bank, and it holds a full banking licence. It is N26, whose account of adopting Claude covers automation of document-heavy processes and customer support.